**`enableChannel()` and `McpServerStatus.capabilities`**

`enableChannel()` is a method that version 0.2.84 of the Claude Agent SDK for TypeScript added for SDK-driven MCP channel activation, where MCP stands for Model Context Protocol. It arrived together with a new `capabilities` field on the `McpServerStatus` type. The release presented the method and the field as serving that one purpose.